Tomás, a data engineer, starts Claude Code on Google Cloud's Agent Platform (formerly Vertex AI), and his requests to Claude Opus 5.6 come back with a 403 error containing the words `requires data sharing`.

Agent Platform returns this error when neither Anthropic nor Google has confirmed the project for zero data retention with Opus 5.6 and data sharing is still off. Tomás has two ways forward:

- **Turn on data sharing.** He opens the Claude Opus 5.6 page from https://docs.cloud.google.com/gemini/platform/models/partner-models/claude and completes its data sharing step for every location he uses. Prompts and responses then go to Anthropic and are retained for at least 30 days.
- **Move to Claude Opus 5.5.** This is the route for anyone who needs zero data retention. It requires finishing the Opus 5.5 confirmation steps, including confirmation from the Anthropic account team, before setting the model.